A secure share link with an expiration date, an NDA and a dynamic watermark can be generated by describing it to Claude in ordinary language. Setting up the structure of a data room (a secure workspace for deal documents), uploading a document or a newer version of one, and searching across files work the same way. These capabilities are the ones listed in the Claude marketplace for the Papermark plugin.